**I keep reading about "standard" and "pushed" requests for logging in with Claude. What's the practical difference for my code?**

They differ in where the authorization parameters travel. Signing in with Claude (beta) accepts both.

With a standard authorization request, you put the parameters in the query string. The authorization endpoint is:

```
https://auth.claude.com/oauth/authorize
```

With a pushed authorization request (PAR), you first send the parameters in the request body to this endpoint:

```
https://auth.claude.com/v1/oauth/par
```

The PAR endpoint returns a `request_uri` value, and you then place that `request_uri` in the authorization URL. So the pushed style adds one call before the authorization step. A standard request doesn't include `request_uri` at all.